**Q: Our app leans on cloud services we can't realistically replicate. I assume we can still start scanning with an LLM before we have a sandbox?**

You can. Anthropic's May 27, 2026 guide "Using LLMs to secure source code" says that if a representative sandbox is impractical because of cloud dependencies, data stores, or other real-world complexities, you can begin with discovery instead. Anthropic says frontier models are good at finding vulnerabilities from analyzing source code alone, and that several teams, including its own, have found this effective. The trade-off arrives at verification: without a running target, findings can't be proven with a proof of concept (PoC), so budget more time for that phase. The sandbox can come later, once the volume of findings justifies it.